**The /init command in Claude Code**

`/init` is a Claude Code command that has Claude generate a CLAUDE.md file for the project. CLAUDE.md is the Markdown file in the project root that Claude Code reads automatically each session as persistent memory. Run the command when you're ready to add that file:

```
/init
```

Afterward, read what Claude wrote and edit it to fit the project.